**Q: Since Claude Code throttles message loops, it's safe to leave two sessions on my workstation talking overnight, isn't it? They can't run up usage.**

They can. Throttling in cross-session messaging, the feature that lets Claude send text between your Claude Code sessions, rate-limits repeated messages per sender and drops identical repeats that arrive within a short window. Two sessions on the same machine that answer each other slowly enough not to be throttled can exchange thousands of messages without any prompt from you, and each delivered message counts toward usage.

Sending can pause after a long exchange, but a slow loop can also continue. To stop it, end one of the sessions or stop it from receiving messages by setting `crossSessionInbound` to `refuse`. End a background session by attaching to it and running `/stop`.